`failed = False` opens the handling of each turn in a manual Python loop over the Anthropic SDK's beta browser toolset. Below, `browser` is the driver, `calls` holds the turn's `tool_use` blocks for it, and `results` collects the answers:

```python
NOT_EXECUTED = "Not executed: an earlier action in this turn failed."

failed = False
for call in calls:
    if failed:
        results.append(
            {
                "type": "tool_result",
                "tool_use_id": call.id,
                "toolset_name": call.toolset_name,
                "content": NOT_EXECUTED,
                "is_error": True,
            }
        )
        continue
    result = browser.tool_result(call)
    failed = bool(result.get("is_error"))
    results.append(result)
```

Once a result is an error, the variable turns true, and every later call in that turn is answered without being run.